**Filtering usage by pricing tier or inference region**

Rows with no inference region set are matched by the value `not_available`, while `global` and `us` select those regions; all three go in `inference_geos[]`. To separate usage by context-window pricing tier, pass `0-200k` or `200k-1M` in `context_windows[]`. Each of these array filters is capped at 100 items. They are parameters of Get Token Usage By Dimension, the Claude API's beta endpoint for organization token usage.

```
GET /v1/organizations/analytics/usage?starting_at=2026-03-01T00:00:00Z&inference_geos[]=not_available
```